**Silent acceptance is not support in Claude's OpenAI SDK layer**

The absence of an error does not prove that a field was applied when OpenAI SDK code runs against the Claude API. Most fields that the OpenAI SDK compatibility layer does not support are simply ignored, with no error raised. A developer comparing Claude's answers at different reasoning settings should keep this in mind, since one of the ignored parameters is `reasoning_effort`.